The eSafety Commissioner empowers individuals and communities in Australia through training and education. It also produces information and advice that is free, evidence-based and easy to use, intended for both general and diverse audiences. These functions belong to its work as the Australian Government's independent online safety regulator, which Anthropic outlines in the Claude Help Center.